# Code review: a Claude Desktop bootstrap response with keys that won't apply

The draft below is meant to be returned by a bootstrap server, the HTTPS endpoint that supplies each Claude Desktop user's configuration.

```json
{
  "bootstrapUrl": "https://config2.example.corp/user/bootstrap",
  "egressProxyUrl": "http://proxy.example.corp:8080",
  "inferenceProvider": "gateway",
  "inferenceGatewayBaseUrl": "https://localhost:8443",
  "managedMcpServers": [
    { "name": "internal-tools", "url": "http://mcp.example.corp/sse", "transport": "sse" }
  ]
}
```

**`bootstrapUrl`: remove.** It is labeled MDM only, meaning the app reads it from the device and ignores it in a response. The same holds for `bootstrapOidc`, `bootstrapHeaders`, `bootstrapHeadersHelper`, `bootstrapEnabled`, and `trustBootstrapDelivery`. Together they decide which server the app uses, how it signs in, and whether it trusts that server, so the server can't alter them.

**`egressProxyUrl`: move.** Claude Desktop may need the proxy just to reach this endpoint. It takes `egressProxyUrl` and `egressProxyPacUrl` from device management or the local configuration file only. Don't add `deploymentMode` (device only) or `disableWslSessions` (MDM profile only) here either.

**`inferenceGatewayBaseUrl`: change the host.** Loopback hosts (`127.0.0.1`, `localhost`, `[::1]`) are ignored in every URL-valued key of a response. The `https` scheme doesn't rescue the value.

**`managedMcpServers`: use HTTPS.** The `sse` transport is fine, but an entry is dropped when its server URL or OAuth authorization-server URL is non-HTTPS or loopback. The desktop log records which keys were dropped and why. Transport isn't restricted: remote `http`/`sse` servers, local `stdio` commands, and the built-in `microsoft365` and `websearch` connectors are all deliverable. Review any future `stdio` entry closely, since it names a command that runs on the device and lets the response start local processes.